Two routes lead to running the Managed Agents API on a server of your own, and the right one depends on what your organization already has. If a Claude Console organization that you belong to has been given access, sign in to the Console and make that organization the active one. If none has, contact your Anthropic account team and ask for self-hosted Claude Managed Agents.